Three price columns are still blank in the cost sheet for a radio station's playlist-notes generator. The developer wants one job, 10 million input tokens and 1 million output tokens on Claude Fable 5.2, priced for each way of running it.

Claude Fable 5.2 and Claude Mythos 5.2 share these USD prices per million tokens:

| Option | Input | Output | This job |
| --- | --- | --- | --- |
| Batch processing | $4 | $20 | $60 |
| Standard | $8 | $40 | $120 |
| Fast mode | $16 | $80 | $240 |

Batch processing halves the standard rates, and fast mode doubles them. Fast mode also depends on the platform. For Claude Fable 5.2 it's offered in Messages API requests on the Claude API, on Claude Models on Google Cloud (Anthropic managed and Google managed), and on Claude in Microsoft Foundry for deployments hosted on Anthropic.